# "It worked on the other machine": four failures when calling Claude on Amazon Bedrock

Each entry concerns the `bedrock-runtime` endpoint and a cause that lies in tooling or environment.

**Python raises `ValueError` over the region.** `AnthropicBedrock` from the `anthropic` package received no `aws_region`. It then searched `AWS_REGION` / `AWS_DEFAULT_REGION` and the boto3 session or AWS profile, including `~/.aws/config`, and came up empty. Supply the region, alone or next to `aws_access_key`, `aws_secret_key` and `aws_session_token`:

```python
from anthropic import AnthropicBedrock

client = AnthropicBedrock(aws_region="us-west-2")
```

**TypeScript traffic lands in `us-east-1`.** The `AnthropicBedrock` client from `@anthropic-ai/bedrock-sdk` defaults to that region when neither `awsRegion` nor `AWS_REGION` is present. Editing `~/.aws/config` won't help, since this SDK doesn't read the region from it. Set `awsRegion: "us-west-2"` in the constructor, where `awsAccessKey`, `awsSecretKey` and `awsSessionToken` also go.

**The `ant` CLI reaches Claude Opus 5.6 but not Claude Sonnet 4.6.** Anthropic's command-line tool sends API version `2026-10-21` by default, and models numbered 4.6 or lower don't support that version on Bedrock. Pass the request body on stdin with `anthropic_version` set to `bedrock-2023-05-31`.

**A cURL signature breaks for Claude Haiku 4.5.** Its ID, `global.anthropic.claude-haiku-4-5-20251001-v1:0`, contains a colon, and such paths need cURL 8.9.0 or later to be signed correctly. Also confirm that `eval "$(aws configure export-credentials --format env)"` ran in this shell, and that the command carries all three signing pieces:

```bash
--aws-sigv4 "aws:amz:us-west-2:bedrock" \
-u "$AWS_ACCESS_KEY_ID:$AWS_SECRET_ACCESS_KEY" \
-H "x-amz-security-token: $AWS_SESSION_TOKEN"
```